Vulcan Technologies, founded in April 2025, had a prototype of its first product ready for Virginia's governor's office by May 1, 2025 and won the contract over established consulting firms. CEO Tanner Jones described how it was built in Anthropic's November 2025 article on YC startups: "The entire prototype was made using Claude. This was pre-Claude Code. It was literally copy-pasting scripts into the web app, swapping out methods."